# A letter to a new teammate about our Claude API code in PHP

Dear Imran,

Before you open the repository, here is what will look unfamiliar. We call the Claude API through the Anthropic PHP SDK, which needs PHP 8.1.0 or higher, so check your local version first. The library is built around named parameters, value objects and builder patterns.

You will see argument names written out in every call. The SDK takes optional arguments as PHP named parameters, and a parameter that has a default value must be set by name. The smallest request looks like this:

```php
$client = new Client();

$message = $client->messages->create(
    maxTokens: 1024,
    messages: [['role' => 'user', 'content' => 'Hello, Claude']],
    model: Model::CLAUDE_OPUS_5_6,
);

$textBlock = array_find($message->content, static fn ($block): bool => $block instanceof \Anthropic\Messages\TextBlock);
echo $textBlock?->text;
```

Look at the last two lines. The reply is not a plain string: `$message->content` holds content blocks, and the words are in the block of class `\Anthropic\Messages\TextBlock`. We search for that block and then print its `text` property.

When you construct a value object such as an image source, you have two styles. The recommended one is the static `with` constructor with named parameters, as in `Base64ImageSource::with(data: 'U3RhaW5sZXNzIHJvY2tz', ...)`. The builder style, `(new Base64ImageSource())->withData('U3RhaW5sZXNzIHJvY2tz')`, is provided too, but please write new code the first way.

One last point concerns credentials. The SDK supports API keys and also Workload Identity Federation. If you authenticate with a personal or service account key that is scoped to the organization, your requests have to carry the workspace ID in the `anthropic-workspace-id` request header.

Best,
Noor